Catching issues earlier, before a release goes out, is the outcome that one Claude Marketplace listing attaches to reviewing changes with more context. The means it names is AI support applied in two places: merge requests and code review. The claim comes from the listing for GitLab, the DevSecOps platform used by developers, security teams and platform teams.